**Q: My notes say Brex automates 60% of expenses, but a colleague quotes 75%. One of us must have misread Anthropic's case study, right?**

Neither of you misread it, because Anthropic's Brex case study contains both numbers. Its headline figures say that Claude helps Brex automate 75% of expense transactions and save customers 169,000 hours per month on expenses and accounting through automation. The same study also states that Brex automates 60% of expenses, saving customers about 73,600 hours monthly with auto-generated receipts and expense documentation. When quoting either percentage, keep it with its own hours figure and wording: 75% goes with 169,000 hours on expenses and accounting, and 60% goes with about 73,600 hours from auto-generated receipts and documentation.